**How `--format jsonl` lays out a list**

`--format jsonl` tells `ant`, the command-line tool for the Claude API, to print every item of a list as its own line of JSON. List endpoints auto-paginate, so a script needs no paging loop. Because an item never spans several lines, `head` and `grep` return complete items instead of pieces of them.

```bash
ant beta:sessions:events list --session-id session_01... --format jsonl | head -n 10
```

This pipeline returns ten whole events from a session. Sessions are a beta resource, which is why the command starts with `beta:`.